**Q: Some of our threaded conversations on the Claude API are oddly slow and I suspect hidden resends. How do I prove it?**

Use request size. With a working message thread, each call after a conversation's first sends only its new messages. When a continue can't go on, the whole conversation is sent again, and an SDK helper may do that, or drop the thread, with no error reaching your code.

Record the bytes of each request, set aside each conversation's first call, and count the large requests among the rest. Report that count beside every timing measurement you produce. A full resend is slower than using no thread, so a timing shown without the count can't tell you whether the thread was working during the run.